`Usage credits ran out before the response was finished.` is a Claude Code message whose fix is to add usage credits. A related message, `Out of usage credits · waiting for auto-reload`, calls for a different first move: let the wait finish. Adding usage credits is the remedy there only if the request still fails once the wait is over.